Claude Platform workspaces without 30-day retention can all gain zero data retention (ZDR) as a side effect of an Amazon Bedrock setup. Two conditions have to hold for the Anthropic organization picked for the Bedrock setup: it serves end customers on Claude Platform, and it has Legacy ZDR. When both are true, ZDR switches on in those workspaces once the terms are accepted. Check the organization for Legacy ZDR ahead of time, and finish separating its Claude Platform traffic before your admin accepts.